**PHP: exact Composer package names for Claude tracing? I keep guessing at the hyphens.**

*Is it `opentelemetry/sdk`? And do I need Guzzle?*

The OpenTelemetry package has a hyphen in it: `open-telemetry/sdk`. Guzzle is part of the install too. For OpenTelemetry tracing, Composer installs the Anthropic PHP SDK, `anthropic-ai/sdk`, together with `guzzlehttp/guzzle:^7`:

```bash
composer require "anthropic-ai/sdk" "guzzlehttp/guzzle:^7"
```

Whether you run a second command depends on the application. If it doesn't use the OpenTelemetry SDK yet, install that with a console exporter so that you can print spans, the records of the SDK's requests and tool uses:

```bash
composer require open-telemetry/sdk
```